**`amazon-bedrock-invocationMetrics` on the `anthropic` Python SDK 1.x**

`amazon-bedrock-invocationMetrics` is a frame in Bedrock streaming responses whose event type the `anthropic` Python SDK does not know. Before 1.x the SDK yielded such events; version 1.x skips them, and this frame is the only known case. Code that filtered the frame out can be deleted. Code that read invocation metrics from it no longer receives them on 1.x, and the SDK asks those users to open an issue.